# Checklist: setting the span content limit across SDK languages and the Console

Use this list when several services send Claude OpenTelemetry traces in Full content mode, where spans include prompts and responses. The content limit caps how much of that text one span holds.

**1. Know the starting point.** The default is 0.75 MB per span. That size fits a 200k-token context window of English text, and it remains below the 1 MB request limit that many observability platforms and proxies enforce.

**2. Pick a direction.**

- Raise the limit, or remove it, when your platform takes larger payloads and you want long prompts and responses kept whole. Plan on about 4 MB for a full 1M-token context window.
- Lower it when the platform, or a proxy sitting in front of it, refuses large requests.

**3. Find the option name for each service's Anthropic SDK.** The option is `traces.max_content_bytes`, with these language-specific spellings:

| Language | Name |
|---|---|
| TypeScript, Java, PHP | `traces.maxContentBytes` |
| C# | `Traces.MaxContentBytes` |
| Go | `option.WithOpenTelemetryTracesMaxContentBytes()` |

**4. Set the limit for a destination in the Claude Console.** While adding the destination, change **Span content** to **Full content**. Then open **Advanced** in the **Traces** section and fill in **Maximum content size in MB**.

**5. Check whether the Console already chose for you.** When the **Provider** is a partner platform, the Console applies a limit that the platform accepts.